**Reading the activities endpoint of Anthropic's Compliance API**

Anthropic's Compliance API has an operation named "Query compliance activities." The API reference on platform.claude.com documents it on the page titled "Activities" and gives its method and path as follows:

```
GET /v1/compliance/activities
```

The reference states the purpose in one sentence: "List compliance activities for the authenticated tenant." The operation is therefore a listing call made with the HTTP method `GET`, and the activities it lists are those of the tenant that the request is authenticated as.

The type that describes the results is called `ActivityListResponse`. It is a union, which is a type whose value can be any one of several alternative types. The reference writes the definition like this:

```
ActivityListResponse = AbuseDecisionReceived or AccountDeleted or AccountMigrationCompleted or 711 more
```

Each "or" in that line separates one alternative from the next. Three activity types are spelled out by name: `AbuseDecisionReceived`, `AccountDeleted` and `AccountMigrationCompleted`. The closing phrase "711 more" stands for the remaining alternatives. Adding the three named types to those 711 gives the full size of the union, which is 714 activity types.